`deniedMcpServers` and `disableClaudeAiConnectors` are Claude Code managed settings keys that take effect from any admin source, meaning remote settings, an MDM or OS-level policy, or a managed settings file. An entry in `deniedMcpServers` applies, and a `true` for `disableClaudeAiConnectors` applies, even when Claude Code selected a higher-ranked source for the rest of the policy. Both need Claude Code v2.1.273 or later to work this way.

```json
{
  "disableClaudeAiConnectors": true
}
```